`KillUserProcesses` is a systemd-logind setting that matters for Claude Desktop SSH remote sessions on Linux hosts. When it is `yes` for the SSH user, the host ends that user's processes at logout. Claude Desktop's remote server and the Claude Code engine then end with the SSH connection that started them, and a running turn can be lost. To keep sessions running, ask the host's administrator to exempt the user, for example with `KillExcludeUsers`.